**Does an MCP server need code to register clients?**

A developer adding OAuth protection to a Model Context Protocol (MCP) server over HTTP doesn't write any code for registering clients. The MCP server isn't a party to registration: an MCP client gets its client ID accepted by dealing directly with the service that logs users in and issues tokens. That service is the authorization server, and the recommended choice for it is an identity provider or authorization server product that already exists.